# Troubleshooting Android builds of a Zoom Video SDK React Native app

Several recommendations in the React Native Video SDK setup guide of the Zoom plugin, a partner-built plugin in Anthropic's knowledge-work-plugins repository, concern getting an Android build to run. They are arranged here by situation.

## The build is on Windows and native builds are unstable

Check how deep the project folder sits. According to the guide, deeply nested paths can trigger instability in the native CMake and Gradle build tools, for example in reanimated build trees and in repeated regeneration of `build.ninja`. It prefers a short workspace path for Android builds on Windows, such as `C:\temp\rn-video-sdk-example`.

## The app is run from the command line

Open `android/local.properties` and confirm that `sdk.dir` points to the Android SDK directory. The guide's Windows example escapes the colon after the drive letter and doubles each backslash:

```properties
sdk.dir=C\:\\Users\\<user>\\AppData\\Local\\Android\\Sdk
```

## The run is driven from a shell

Before `react-native run-android` is started, the guide wants `ANDROID_HOME` and `ANDROID_SDK_ROOT` exported or set, and `PATH` must include `platform-tools`.

## The project was copied from the SDK sources and Metro cannot resolve the package

Metro is React Native's JavaScript bundler. Look for a local relative dependency written as `"@zoom/react-native-videosdk": "../"`. The guide says not to keep it unless the parent package exists at that exact location. Its remedy for avoiding Metro resolution failures is to pin or install a concrete version, with `@zoom/react-native-videosdk@2.4.5` as the example.